An engineering lead at a software startup is running a tabletop exercise. He needs a realistic clock: if one developer's access token leaks, how long might the team have before the whole cloud account is lost?

Anthropic has documented a real case. Its September threat intelligence report described a compromise that went from one stolen developer token to full administrative control of a cloud environment in roughly three hours. Anthropic Cybersecurity Lead Michael Moore cites the case in his December 18, 2026 article "Seven security projects for defenders to start now."

Moore uses it to show what has changed for defenders: the amount of time they have when something goes wrong. The figure describes one compromise and is not an average. For his exercise, the lead can set the scenario at about three hours from stolen token to full administrative control and see which response steps fit inside that window.